**Getting an inventory of plugin marketplaces in Claude Enterprise**

An administrator of a Claude Enterprise organization who wants to see every organization-owned and personal plugin marketplace through an API sends a GET request to `https://api.anthropic.com/v1/organizations/plugin_marketplaces`. That endpoint is named List Plugin Marketplaces and belongs to the Plugins API. Two kinds of organization are excluded from it: Claude Platform organizations, also called Claude Console organizations, and organizations that have HIPAA readiness turned on.